**In the claude-cookbooks Chief of Staff Agent, doesn't the top-level agent run the hiring script itself?**

No. In the expected flow of the Chief of Staff Agent, an example in Anthropic's claude-cookbooks repository, that job belongs to the Financial Analyst subagent. For the sample command `/budget-impact hiring 5 engineers`, the Financial Analyst executes the Python script `hiring_impact.py` and receives the analysis results back from it. The subagent then generates a report and returns its findings to the Task tool, which is how the main agent reached it in the first place. The Task tool passes those subagent results up to the Chief of Staff, so the results travel from script to Financial Analyst to Task tool to main agent.